It is April, and the head of a virtual events agency wants to know whether video use is up on last year. Setting four months against a full twelve would mislead. `getYTDComparison()`, in the minutes-calculation guide of the partner-built Zoom plugin (anthropics/knowledge-work-plugins), compares like periods. It takes year-to-date Zoom Video SDK participant-minutes, the sum of every participant's session time, from `getYTDUsage()`. It then calls `calculateMonthlyUsage(currentYear - 1, month)` for January through the current month and sums the results into `lastYearTotal`.

```javascript
const yearOverYearChange = lastYearTotal > 0
  ? ((currentYTD.ytdTotals.totalParticipantMinutes - lastYearTotal) / lastYearTotal * 100)
  : null;
```

The change is returned as a year-over-year percentage with one decimal, using `toFixed(1) + '%'`. If the prior-year total is zero, the function returns `'N/A (no prior year data)'` instead. Both years' totals are included, and the previous year carries a note that in April reads `Same period (Jan-4)`.